**Q: No test set, no scoring script, just a summarizer on the Claude API that feels mediocre. Is `/claude-api hillclimb` where I begin?**

Begin with `/claude-api build-eval` instead. Hill-climbing is the loop of running a fixed eval, changing the app, and re-running to see whether a number moved. Without an eval there is no number, and the loop amounts to editing and hoping. The `/claude-api hillclimb` flow stops at its first check when no eval script exists and routes you to `/claude-api build-eval`. Return to hill-climbing once you hold two things: a script you can run from the command line against a fixed set of prompts, and a baseline number from it to compare later changes against.